`last_run_at` is a read-only string at `items.schedule.cron.last_run_at` in the Anthropic Terraform provider's `anthropic_beta_deployments` data source. It gives the time at which the deployment's most recent scheduled run actually started. The value is null until a scheduled run completes. It is preserved after the deployment is archived, and manual runs do not update it.